**"cut off at max_tokens, so not run"**

This string is the `tool_result` content given to every tool call in a truncated response by the main loop of Anthropic's Python orchestration mode example for the Claude API (`claude-opus-5-6`). It is produced by the first case of the dispatch, which wins before any tool name is compared:

```python
match block.name:
    case _ if response.stop_reason == "max_tokens":
        output, is_error = "cut off at max_tokens, so not run", True
```

The result carries `is_error` true. Neither `Workflow`, the tool that fans out to parallel subagents, nor `bash`, which executes commands locally without a sandbox, is run for such a response.